**I assumed I could call `client.organization.federation.rules.delete(id)` to get rid of an old rule, but I can't find it. Am I missing something in the TypeScript SDK?**

You aren't missing it. Delete is not among the federation rule methods in the Anthropic TypeScript SDK. The one to look at is `archive`, one of three methods that act on a single rule by its ID:

```ts
// GET /v1/organizations/federation_rules/{federation_rule_id}
client.organization.federation.rules.retrieve(federationRuleID);

// POST /v1/organizations/federation_rules/{federation_rule_id}
client.organization.federation.rules.update(federationRuleID, { ...params });

// POST /v1/organizations/federation_rules/{federation_rule_id}/archive
client.organization.federation.rules.archive(federationRuleID);
```

Use `retrieve` to read a rule, `update` to change it, and `archive` to archive it. All three return a `FederationRule`. Only `update` takes a params object, and it sends a POST to the same path that `retrieve` reads with a GET.